Headers for an MCP server that should not be written statically, such as credentials, can be produced by a program that Claude Desktop on 3P runs. The program writes a JSON object of HTTP headers to stdout, and the result is layered on top of the fixed values in `headers`. On a conflict, the program's output takes precedence. An administrator enables this by putting the executable's absolute path into the `managedMcpServers` entry as `headersHelper`.